If Claude writes `eval(` into a file during a Claude Code session, the edit goes through first, and a warning is then added to Claude's context for its next step. A second `eval(` in that same file during that session produces no new warning, since the limit is one per pattern, file, and session. This behavior comes from the security-guidance plugin's per-edit check, a pattern match on newly written content that is free of usage cost because no model is called.